**Three ways to ship an app on Claude Haiku 5.5 under the preserved-thinking check**

Claude Haiku 5.5 checks every replayed `thinking` block against the system prompt, tools and messages that originally preceded it. On this model, and equally on Claude Fable 5.1, Claude Opus 5.5 and Claude Sonnet 5.5, a failing request sent without the `prefix_mismatch_behavior` field may return a 400 or may go through. That leaves an application three designs.

**Append only.** Nothing already sent is ever changed. Achieving this means auditing more than the function that assembles requests: truncation and compaction, reminder injection, media handling, resuming from storage, restarts and deploys, plugin or MCP connections, sub-agent transcripts and model switches can all alter `system`, `tools` or `messages`.

**Set the field.** A request that includes `prefix_mismatch_behavior` is opted in to enforcement.

**Handle both outcomes.** An app that edits history and leaves the field unset must cope with the 400 and with the error-free response. A hundred clean requests do not guarantee the next one.

The platform can narrow the uncertainty. On Amazon Bedrock and Google Cloud Vertex AI, accounts and projects whose first use of Claude there fell on or after August 31, 2026 receive the 400 for these four models with the field unset. Earlier accounts and projects remain in the "might or might not" group.

Changing models can remove it. Claude Fable 5.2, Claude Mythos 5.2 and the 5.6 models enforce the check for every account and have no record-only mode. Claude Mythos 5.1 enforces it by default.